**`disableNonessentialTelemetry` and Code session feedback reports**

`disableNonessentialTelemetry`, when set to `true`, turns off feedback reports from Code sessions in Claude Desktop on third-party (3P). Those reports, available in version 20.3155.0 or later, are zip files saved in `~/.claude/feedback-bundles/`. A full reset of the device's 3P state doesn't delete them, so they need separate removal, although Claude Code's own cleanup can delete older reports.